Suppose you added a plugin, a bundle of skills, MCP connectors, commands, and agents, in claude.ai and later start working in a terminal. There's no need to install it again for Claude Code, because each plugin is stored on your Claude account. You can also manage it from the Claude Code command line, which covers plugins that reach Claude Code from your account in this way. Such plugins are known as synced plugins.